**Which skills come with Metricool Social Media Management for Claude?**

Three skills are included: `metricool-best-time`, `metricool-get-started` and `metricool-insights`. The first, `metricool-best-time`, finds the best days and hours to post on each of your networks. Setup is handled by `metricool-get-started`, which takes you from checking the connection to scheduling a first post. For performance, `metricool-insights` reads the last 30 days of every connected network. The plugin is made by Metricool Software S.L., and all three skills work through the Metricool connector and your Metricool sign-in.